**We convert every chart to JPEG before Claude sees it, because I was told that's all it reads. Still necessary?**

No. Claude's Messages API accepts four media types for images: `image/jpeg`, `image/png`, `image/gif` and `image/webp`. A chart exported as PNG, GIF or WebP can go in as it is. Conversion matters only when a file is in a format outside that list.

Delivery is a separate choice from format. Every image reaches Claude through one of three source types: `base64`, `url` or `file`, the last of which references an image uploaded through the Files API. Claude reads text and images in the same request, so the chart and your question about it can be sent together.